**Okay, my vault exists in Claude Managed Agents but it's empty! How do I put a secret into it and then see everything that's in there?**

Each secret in a vault is called a credential, and both tasks use the vault's `credentials` path:

```
POST /v1/vaults/{vault_id}/credentials    CreateCredential
GET  /v1/vaults/{vault_id}/credentials    ListCredentials
```

CreateCredential adds one secret to the vault named in the path. That secret can be an MCP credential (OAuth with auto-refresh, or a static bearer token) or an `environment_variable` credential. ListCredentials lists the credentials held in that vault. From the Python or TypeScript SDK, the equivalents are `client.beta.vaults.credentials.create` and `client.beta.vaults.credentials.list`, and the SDK adds the required `managed-agents-2026-04-01` beta header for you.